**Which Claude model should I try first for a coding assistant that has to feel fast?**

*We're building a tool that handles small, clearly defined coding tasks and some agent steps. I want good answers without long waits. Is there a model aimed at that?*

Try Claude Sonnet 5.6. Anthropic positions it as offering the best combination of speed and intelligence for well-scoped coding, agent, and enterprise workloads, which matches the tasks you describe. Its model ID is `claude-sonnet-5-6`. Cloud platforms have their own model IDs and setup, so if you call Claude through one, check your platform's ID before you change any code. If your project already runs on Claude Sonnet 5.5, expect some breaking changes, including thinking that can't be disabled.